A book publisher's marketer wants an author-interview promo that looks like a filmed podcast, cutting from a wide front view to a side view and then to a closer shot.

The QuickDesign skill's UGC video pipeline calls this style angle-cut transitions. It is for podcast, editorial, cinematic or multi-shot storytelling, or for users who explicitly ask for "different angles". For segments 2..N, angle-shifted reference images are generated with the image model nano-banana-2, for example wide-front, then 3/4 side, then close mid-shot front. Each edit costs about 24 credits at 2K, the default, or about 48 credits at 4K when product detail matters.

The skill says angle-cut is likely better even without such a request when the reference image carries scene-narrative weight, such as an editorial pose, prop interaction or dramatic lighting. The agent then surfaces the choice in the plan summary so the user can switch.